`dontAsk` is the Claude Code permission mode for unattended CI runs: tool calls that need approval are denied rather than prompted. Pair it with `--allowedTools` to pre-approve the tools the job needs:

```bash
claude -p "run the test suite" --permission-mode dontAsk --allowedTools "Bash(npm test)" "Read"
```

No isolation is needed beyond what your CI runner provides. Cloud sessions ignore `dontAsk` when it comes from settings files.